**Fast mode rates per Claude model? And are caching and US-only inference figured from the fast price or the normal one?**

Fast mode (up to 2.5x higher output tokens per second) is priced per million tokens as follows:

| Model | Input | Output |
| --- | --- | --- |
| Claude Fable 5.2, Claude Mythos 5.2 | $16 | $80 |
| Claude Opus 5.6, Claude Opus 5.5 | $8 | $40 |
| Claude Opus 5 (fast mode in research preview) | $10 | $50 |

Prompt caching multipliers and the data residency multiplier apply on top of these fast mode prices. On Opus 5.6 in fast mode, a 5-minute cache write at 1.25x comes to $10 per million tokens. US-only inference at 1.1x raises input to $8.80 and output to $44. Fast mode can't be used with the Batch API.